When is it safe to send real traffic after pointing a workspace at your own Amazon S3 bucket with Enterprise Frontier Safeguards (beta)? Ten minutes after test requests, containing nothing sensitive, start producing new objects in the bucket. Before that, Sealed Safety Data might still reach Anthropic-managed storage, because the change doesn't reach every Anthropic server at once. If a different workspace already writes to the same bucket, fresh objects don't show that this change took effect, and your Anthropic account team should be asked first. The objects to watch for appear under `slab/` or `safeguards-data/slab/`.